A toy maker adds a parts catalog tool hosted in a newly built network segment, and Claude's requests are blocked before they arrive. A teammate proposes disabling the safeguard that rejects them.

The catalog is a Model Context Protocol (MCP) server behind an MCP tunnel in Claude Enterprise, and the tunnel's proxy logs `IP validation failed`. Keep IP validation on. The useful step is to see which address the server's hostname resolves to, using the server's real hostname in place of the example:

```bash
dig +short docs-mcp.example.corp
```

Run it on the proxy's host or, for a Helm install, from a pod in the cluster. Then judge the result. Allow another address range only if the returned address is legitimate, as it would be if it belongs to the new segment where the catalog runs.